**Where the Anthropic Terraform provider reads `organization_id` and `workspace_id`**

The `organization_id` and `workspace_id` arguments of the Anthropic Terraform provider come from one place only: the provider block.

```hcl
provider "anthropic" {
  organization_id = "00000000-0000-0000-0000-000000000000"
  workspace_id    = "wrkspc_00000000000000000000000"
}
```

Similar names exist elsewhere, but they belong to the credential. These are the federation environment variables `ANTHROPIC_ORGANIZATION_ID` and `ANTHROPIC_WORKSPACE_ID`, plus the settings with the same names in a profile file. A profile's `workspace_id`, for instance, names the workspace to sign in to.